**Decision guide: plain arrays and hashes or role classes for Claude messages in PHP and Ruby**

A message can be written as plain data or as an SDK object. With Claude API version `2026-10-21`, the objects come from three classes: `UserMessageParam`, `AssistantMessageParam`, and `SystemMessageParam`. The work you face depends on the form your code uses.

**Your Ruby code writes hashes.** Nothing changes in SDK v2. The object side is what moved: `Anthropic::MessageParam` became a union of the three classes, and `Anthropic::Beta::BetaMessageParam` a union of its three.

**Your PHP code writes arrays.** They still need `'role'`. A `Role` enum case in that slot continues to run, but PHPStan now flags it, so prefer the string.

**Your PHP code converts arrays to objects.** `MessageParam::fromArray()` throws "Call to undefined method", and so does `(new MessageParam())->withContent()`. Make the call on the role's class, which fills in `role`.

**Your PHP code switches roles on an object.** Build the class for the other role. `withRole()` takes only the string and answers a `Role` case with a `TypeError`.

**Your Sorbet signature used `MessageParam::OrHash`.** That constant is gone, and each role class now carries its own `OrHash`. For instances of any role, use `Anthropic::MessageParam::Variants` (`BetaMessageParam::Variants` in beta), because the bare `Anthropic::MessageParam` type rejects an instance.

**Your RBS files use `Anthropic::Models::message_param`.** Its meaning changed from the hash form of a message to the union of the three classes. It is the type to choose when you need `role` or `content`, which a value typed `Anthropic::MessageParam` lacks. The beta alias is `Anthropic::Models::Beta::beta_message_param`.